In an organization where every new artifact needs approval, a plugin's action alone does not guarantee that an artifact goes through: one created or allowed only by a plugin can be refused. Sessions with no one available to answer skip the permission prompt entirely and refuse a new artifact immediately. These two approval rules were introduced by Claude Code 2.1.327.